Merging, splitting and rotating PDFs at the command line can each be done with a short keyword: `burst` splits input.pdf, `cat output merged.pdf` joins file1.pdf and file2.pdf, and `rotate 1east output rotated.pdf` saves a rotated copy. Those keywords belong to pdftk, which the pdf skill in Anthropic's anthropics/skills repository includes for use if the tool is available.

```bash
pdftk input.pdf burst
pdftk file1.pdf file2.pdf cat output merged.pdf
pdftk input.pdf rotate 1east output rotated.pdf
```